A consultancy builds an internal admin panel that works with several separate Claude Platform organizations, one per client project. The developer keeps a hand-edited file describing each organization, and the file keeps drifting out of date. She would rather have the panel ask the platform for details about an organization.

The Admin API offers a way to do that. On August 18, 2025, Anthropic added a new endpoint to the Admin API for retrieving organization information, covered in the Organization Info Admin API reference. The panel can call this endpoint and show what it returns in place of the hand-kept notes. It is distinct from the Usage and Cost API released the same day, which allowed administrators to programmatically monitor usage and cost data. For information about the organization itself, the Organization Info endpoint of the Admin API is the one to call.